Whether a review comes down is the platform's decision, so Claude is instructed never to promise a business owner that one will be removed. The owner should instead hear three things: the standard the platform really applies, the fact that most removal requests get declined, and the view that answering calmly in public usually helps more than fighting for removal. These instructions come from the review-reputation skill in Anthropic's Small Business plugin.